# Design note: wiring Azure services in several languages to Claude through federation

**Context.** Our Azure services already use the Azure Identity client library and will call the Claude API through Workload Identity Federation, exchanging Microsoft Entra ID v2.0 tokens for Anthropic access tokens.

**Token source.** Services get the Entra token from `DefaultAzureCredential` with the scope `api://<APP_ID>/.default`, where `<APP_ID>` is the client ID of the app registration representing the Claude API. We avoid per-platform endpoint code because the library chooses the right endpoint on any Azure platform, including AKS with Entra Workload Identity.

**SDK option by language.** Each service supplies that token through its Anthropic SDK's identity token option:

| Language | Option |
| --- | --- |
| Python | `identity_token_provider` |
| TypeScript | `identityTokenProvider` |
| PHP | `identityProvider` |
| C# | `IdentityTokenProvider` |
| Go | `option.WithFederationTokenProvider()` |
| Java | `IdentityTokenConfig` |
| Rust | `.identity_token()` |

**Federation rule.** A rule maps a managed identity, matched by object ID and tenant ID, to an Anthropic service account. The inference worker's rule is:

```json
{
  "name": "azure-inference-worker",
  "issuer_id": "fdis_...",
  "match": {
    "audience": "<APP_ID>",
    "claims": { "oid": "<object ID>", "tid": "<TENANT_ID>" }
  },
  "target": { "type": "service_account", "service_account_id": "svac_..." },
  "workspace_id": "wrkspc_...",
  "oauth_scope": "workspace:developer",
  "token_lifetime_seconds": 600
}
```

**Python client.** The helper below takes any function that returns the Entra token as a string and reads the Anthropic identifiers from environment variables:

```python
import os

import anthropic
from anthropic import WorkloadIdentityCredentials


def build_client(fetch_entra_token):
    return anthropic.Anthropic(
        credentials=WorkloadIdentityCredentials(
            identity_token_provider=fetch_entra_token,
            federation_rule_id=os.environ["ANTHROPIC_FEDERATION_RULE_ID"],
            organization_id=os.environ["ANTHROPIC_ORGANIZATION_ID"],
            service_account_id=os.environ["ANTHROPIC_SERVICE_ACCOUNT_ID"],
            workspace_id=os.environ.get("ANTHROPIC_WORKSPACE_ID"),
        ),
    )
```

The rule, organization and service account IDs are read with `os.environ[...]`, while the workspace ID is read with `os.environ.get`. Callers use the returned client for ordinary `client.messages.create(...)` requests.